A procurement agent compares supplier quotes through a dozen tool calls per job. Its logs say 65% of input tokens come from stored context, and the developer has nothing to judge that against.

The figure is the cache-read share: tokens read from the prompt cache divided by all input tokens. Anthropic aggregated first-party Claude API usage for the 14 days ending August 23, 2026, covering 303,003 organization-days across 106,487 organizations. The median share for agent loops was 84.2%, and the upper quartile was 91.7%, which puts 65% well below typical. Check that the comparison applies. An organization-day counted as an agent loop only if caching was used and it made at least 10 requests carrying tool definitions and tool results, with 9 or more prior tool calls per prompt on average. The procurement agent's share can be computed from the `usage` fields of its responses.